**Reference card: Claude API delivery errors and what happens after each**

When the Claude API can't deliver OpenTelemetry spans to a *destination* (your configured OTLP endpoint), the Console's **Delivery** column reads **Failing**. Hover over the word to see the last error, then match it below. Retries happen later and only a limited number of times.

| Error | Likely cause | Retried? |
| --- | --- | --- |
| Invalid address | Hostname missing, or not resolving to a public IP address | Yes |
| Temporary DNS failure | Lookup failed, for example on a DNS server error | Yes |
| Connection failure | The API couldn't connect | Yes |
| TLS failure | TLS trouble, for example with the certificate | Yes |
| Timeout | No response within the delivery timeouts | Yes |
| Status 408, 429, or 5xx | Endpoint overloaded, limiting request rate, or in error | Yes |
| Status 401 or 403 | Wrong authentication header | No |
| Status 404 | Wrong path in **OTLP endpoint URL** or **Traces endpoint URL** | No |
| Another 4xx status | Request refused, for example for size or format | No later retry |
| Redirect (status 3xx) | Endpoint redirected the request | No |

One exception softens the "another 4xx" row: when a gzip-compressed request gets `400`, `406`, `415`, or `422`, the API resends the same spans immediately without compression.

A redirect has the sharpest consequence. The API doesn't follow it and disables the destination, so replace the configured URL with the redirect's target. The API also disables a destination after all deliveries fail for 24 hours. In both cases the column reads **Disabled**, and hovering over it shows the reason.